# Design Note: Presenting Claude Enterprise Spend to Stakeholders

**Goal.** An admin of a Claude Enterprise organization on usage-based billing needs to explain spend after the move to unified Claude, which joins chat and Claude Cowork in one conversation. A bare number tends to prompt the question of whether it can be lower, so the presentation shows spend beside the work it paid for.

**Structure.** Three questions, taken in this order:

1. *How much are we spending?* Everyone starts from one figure. Trends tell more than totals, and views by team or function tell more than an organization-wide average.
2. *What is it going toward?* Smart reports show workstreams and kinds of output, with spend attached at list price. Surveys capture what members say changed for them.
3. *Does this spend make sense for us?* The organization answers this from its own priorities, and the answer may vary by team and over time.

**Evidence from a pilot.** A small group given unified Claude first supplies before-and-after spend for the same people, the work they started delegating, who neared or reached a spend limit, and the effect of a changed limit or model setting. An organization that moved all together has the same data and controls.

**Interfaces for your own tools.** The Analytics API offers engagement, adoption and cost data; only the Primary Owner can turn it on and create its key, and its usage and cost data is in beta. The Usage and Cost Analytics API reports token usage and cost by model and other dimensions. OpenTelemetry streams Cowork events into existing observability tools. The Spend Limits API covers individual limits and increase requests.

**Ownership.** The mix of work may take time to settle, so a named person or team reviews the numbers regularly.